The QuickDesign skill covers the case where a user can't or doesn't want to look up a brand's numeric Facebook page ID, which `quickdesign spy add` would need to register the brand in the Spy Brands ad library. Claude is told to fall back to skipping rather than asking again in a loop. It says plainly that the brand can't be added in this turn and carries on with whatever parts of the original task do not depend on that brand.